**Controlling tool use with `tool_choice` in the Claude API**

A tool in the Claude API is described by a name, a description and a JSON Schema for its inputs. Offering tools does not settle whether Claude calls them. The `tool_choice` parameter governs that, and it takes four values.

| Value | Effect |
| --- | --- |
| `{"type": "auto"}` | Claude decides whether a tool is needed. This is the default. |
| `{"type": "none"}` | Claude cannot use tools. |
| `{"type": "any"}` | Claude has to use at least one tool. |
| `{"type": "tool", "name": "..."}` | Claude has to use the named tool. |

The last two rows are forced tool use, since both require a call. They differ in whether the request names the tool.

The number of calls is a separate setting. By default, one response may contain several tool calls. A `tool_choice` value of any type can carry `"disable_parallel_tool_use": true`, which caps the response at one tool:

```json
{"type": "auto", "disable_parallel_tool_use": true}
```

Forced tool use depends on the model. Claude Fable 5 and Claude Opus 5 accept both `any` and `tool`. Eight models answer either value with a 400 error: Claude Fable 5.2, Claude Fable 5.1, Claude Mythos 5.2, Claude Mythos 5.1, Claude Opus 5.6, Claude Opus 5.5, Claude Sonnet 5.6 and Claude Sonnet 5.5. The error message reads:

```
tool_choice: type "tool" and "any" are not supported for this model.
```

On those eight models, `auto` and `none` are unaffected by the restriction.